Freedom Forever's file validation agent is a Claude deployment that processes about 1,500 documents, validating utility bills against the solar installer's internal system requirements. The bills often include meter numbers and past usage data shown in charts instead of text, which traditional OCR (optical character recognition) struggles with. Many uploads are photos of a document held in someone's hand, and the agent handles them without issue, Anthropic's case study reports. VP of Product Rob Richardson said that where validation rules had gaps, enabling web search let the agent fill in missing information and commit the learnings to a knowledge base for future runs.